**We'd like to keep the log's verifier keys on disk. When would we need to refresh them?**

Holding them locally is supported. A verifier for the Access Transparency transparency log (beta, Compliance API) can call `GET /v1/compliance/transparency_log/keys` on every run, or it can keep the key set itself. If you keep it, the trigger to read the endpoint again is a checkpoint signature whose `key_hash` you do not hold; that hash is the first 4 bytes of the signature line's decoded base64 value. Compare any key that you pick up with Anthropic's published key fingerprints, because a key missing from them is not legitimate, whatever the endpoint returns.